An old invoice-processing job is being retired, and Yuki has to detach its service account from the finance team's Anthropic workspace. Her Go script should first inspect that one entry, and she is unsure which of the two IDs to pass as the string.

It is the service account's ID. In the Anthropic Go SDK, the beta methods `Get` (GET), `Update` (POST) and `Remove` (DELETE) on `client.Beta.Organization.Workspaces.ServiceAccounts` act on /v1/organizations/workspaces/{workspace_id}/service_accounts/{service_account_id}. Each takes `serviceAccountID`, not `workspaceID`, as the positional string argument, followed by a params struct. `Get` and `Update` return `*anthropic.BetaServiceAccountWorkspaceMember`, and `Remove` returns `*anthropic.BetaOrganizationWorkspaceServiceAccountRemoveResponse`.

```go
// getParams:    anthropic.BetaOrganizationWorkspaceServiceAccountGetParams
// removeParams: anthropic.BetaOrganizationWorkspaceServiceAccountRemoveParams
entry, err := client.Beta.Organization.Workspaces.ServiceAccounts.Get(ctx, serviceAccountID, getParams)
res, err := client.Beta.Organization.Workspaces.ServiceAccounts.Remove(ctx, serviceAccountID, removeParams)
```